**I'd like to know how the final valuation summary is laid out before I try the DCF command from Anthropic's financial-analysis plugin. What sections does it have?**

The discounted cash flow (DCF) command in anthropics/financial-services includes an example template, filled with placeholders and sample figures, under the heading `VALUATION SUMMARY: [Company] ([Ticker])`. It has four parts. Comparable Companies Analysis lists the peer group and the median EV/EBITDA and EV/Revenue with their ranges, where EV is enterprise value. DCF Valuation (Base Case) gives the implied share price, current price and implied upside. Valuation Cross-Check compares implied EV/EBITDA and P/E (price to earnings) with peer medians and shows terminal value as a share of EV. Key Assumptions covers revenue CAGR (compound annual growth rate), terminal EBITDA margin, WACC (weighted average cost of capital) and terminal growth.